**Isolating an agent sandbox under Linked billing**

Linked billing is part of Claude Platform OAuth, which is a Beta Service. Each customer that you link gets an OAuth access token that can bill only that customer, which suits an agent that runs in a sandbox on one customer's behalf. Read section 4.1(b) of the Linked Billing Beta Terms before you build this arrangement, and take any questions about it to your Anthropic account team.

The design divides the tokens between two places. Your back end keeps the refresh token, performs the refreshes, and delivers every new access token to the sandbox. The sandbox holds the access token and nothing more; the refresh token never enters it.

Delivering a token requires knowing whose token to deliver. Work that out from the identity of the sandbox itself, for example its pod identity. A value that the sandbox sends, such as a customer name in a request for a token, must never settle the question. Once the customer is known, the sandbox receives that customer's token and no one else's.

The sandbox also has to be cut off from your own identity. It should have no mounted identity token and no route to a cloud metadata server. The risk is a JWT that matches your app's client authentication or one of your federation rules. Code that obtained one could authenticate as your app or as one of your service accounts.